High resolution on Claude 4.7 and later models has a token price: one image can take up to roughly three times as many visual tokens (28×28-pixel patches) as on a standard-tier model. A 3840x2160 px image, for instance, uses 4,784 tokens against 1,560. The additional fidelity serves computer use, screenshot understanding and dense documents. When a task does not need it, downsample images before sending to control token cost. Resizing before upload is also preferred for minimizing latency and simplifying coordinate-based workflows.